# `promptCacheTtl` set to `1h` with an API key or cloud provider

Setting `promptCacheTtl` to `1h` gives Claude Code's main conversation a one-hour prompt cache when you sign in with an API key or use a cloud provider, where the default time to live (TTL) is five minutes. The setting requires Claude Code v2.1.242 or later. It reaches only the main conversation. Subagents, compaction, and other requests outside it stay at five minutes until you pick a TTL for their bucket as well, with `subagentPromptCacheTtl` or `CLAUDE_CODE_SUBAGENT_PROMPT_CACHE_TTL`.